Code review on a dog-walking marketplace turns up an odd line in its TypeScript backend. To get a token-based copy of the Claude API client, someone blanked out the key by hand:

```typescript
const tokenClient = client.withOptions({ authToken, apiKey: null });
```

That was needed on `@anthropic-ai/sdk` v0, where a client holding both a key and a token sent both. On v1, which uses API version `2026-10-21`, a client holds one credential, and a credential passed to `withOptions` replaces the one belonging to the client being copied. The shorter form switches the copy to the token:

```typescript
const tokenClient = client.withOptions({ authToken });
```

The longer line doesn't throw, because `null` isn't counted as a credential. Passing two real credentials in one `withOptions()` call does throw a `TypeError`.